**Inside the `message_delta` event: `delta` and `usage`**

`message_delta` has two parts worth reading in a Claude Messages API stream. Its `delta` object holds the final `stop_reason` and `stop_sequence` of the response. Its `usage` object holds token counts, and those counts are cumulative: the `15` below is a running total, not the number of tokens added by this one event.

```json
{"type": "message_delta", "delta": {"stop_reason": "end_turn", "stop_sequence": null}, "usage": {"output_tokens": 15}}
```